# Troubleshooting: the method or value you expected is missing from a Rust beta client

Several beta clients in the Anthropic Rust SDK have fewer or different methods than a create, retrieve, update, list and delete pattern would suggest.

**There is no `delete`, `update` or `create` on `client.beta().memory_stores().memory_versions()`.**
That client, which handles the memory versions of a memory store, offers only `retrieve`, `list` and `redact`. To redact a version, call `redact(MemoryVersionRedactParams)`. It sends `POST /v1/memory_stores/{memory_store_id}/memory_versions/{memory_version_id}/redact` and returns `BetaManagedAgentsMemoryVersion`.

**There is no `update` on `client.beta().skills()`.**
Four methods exist. `create(SkillCreateParams)` sends `POST /v1/skills` and `retrieve(SkillRetrieveParams)` sends `GET /v1/skills/{skill_id}`, each returning `BetaSkill`. `list(SkillListParams)` sends `GET /v1/skills` for a `Page<BetaSkill>`, and `delete(SkillDeleteParams)` sends `DELETE /v1/skills/{skill_id}` for a `BetaDeletedSkill`.

**There is no `list` or `retrieve` on `client.beta().user_profiles().action_urls()`.**
Creation is the single operation. `create(ActionUrlCreateParams)` sends `POST /v1/user_profiles/{user_profile_id}/action_urls` and returns `BetaUserProfileActionUrl`.

**`verify_signature` on `client.beta().webhooks()` gives back no event.**
Its return type is `()`, Rust's unit type. To obtain a `BetaWebhookEvent`, call `verify(payload, headers)` or `unwrap(payload, headers)`, which take the same two arguments as `verify_signature(payload, headers)`.

**`parse_unverified` on `client.beta().webhooks()` has no headers argument.**
Its form is `parse_unverified(payload)`, and it returns `BetaWebhookEvent`. It is the only one of the four webhook methods without `headers`. None of the four has an API endpoint paired with it, unlike the other methods on this page.